# How to register a CA certificate on a tunnel with the Claude API

The Tunnels API, part of the Claude API, lets you attach a public certificate authority (CA) certificate to a tunnel. The operation is called Create Tunnel Certificate, and its route is `POST /v1/tunnels/{tunnel_id}/certificates`. The Tunnels API is in research preview and may change without a deprecation period.

**Step 1: Find the tunnel's ID.** The path parameter `tunnel_id` is a string of the form `tnl_...`. The command below reads it from the shell variable `TUNNEL_ID`.

**Step 2: Prepare the certificate.** The request body has one parameter, `ca_certificate_pem`, which carries an X.509 CA certificate as PEM-encoded text. Send exactly one certificate, leave out all private-key material, and stay within 8KB (a maximum length of 8192).

**Step 3: Set the headers.** Every request must include `anthropic-beta: mcp-tunnels-2026-06-22`. Two more headers, `anthropic-version` and `anthropic-workspace-id`, are optional.

**Step 4: Send the request.**

```bash
curl https://api.anthropic.com/v1/tunnels/$TUNNEL_ID/certificates \
    -H 'Content-Type: application/json' \
    -H 'anthropic-version: 2026-10-21' \
    -H 'anthropic-beta: mcp-tunnels-2026-06-22' \
    -H "Authorization: Bearer $ANTHROPIC_API_KEY" \
    -d '{
          "ca_certificate_pem": "ca_certificate_pem"
        }'
```

The string `"ca_certificate_pem"` on the right-hand side of the JSON is a placeholder. Replace it with the PEM text of your public CA certificate. This command authenticates with an `Authorization: Bearer` header that holds your API key, sends the optional `anthropic-version` header with the value `2026-10-21`, and omits `anthropic-workspace-id`.